**Q: I'm an Owner and can't find any retention option for Claude Tag sessions. Am I looking in the wrong place?**

There are two places to check once you've finished Claude Tag setup. The first is the **Retention period for Claude Tag sessions** row, in the **Data retention** section of **Organization settings > Data and privacy**. The second is the **Retention policy** row in **Organization settings > Claude Tag**.

If you're an Owner, setup is complete, and neither row appears, your organization doesn't have access to the setting. This setting, which deletes Claude Tag's Slack sessions after 30 to 36,500 days without activity, requires the Enterprise plan. The custom retention setting for chats, projects, and artifacts isn't a substitute, because it doesn't apply to Claude Tag transcripts or memory.